# How to Initialize the Zoom Video SDK for Web and Join a Session

These steps follow the video-sdk skill of the partner-built Zoom plugin in Anthropic's knowledge-work-plugins repository. They assume a client already created with `ZoomVideo.createClient()`.

**1. Pick an asset source.** The second argument of `client.init()`, called `dependentAssets`, says where the SDK's assets come from.

| Value | Location |
|---|---|
| `'Global'` (default) | `https://source.zoom.us/videosdk/{version}/lib/` |
| `'CDN'` | `https://dmogdx0jrul3u.cloudfront.net/videosdk/{version}/lib/` |
| `'CN'` | `https://jssdk.zoomus.cn/videosdk/{version}/lib` |
| Custom | Full path to self-hosted assets |

**2. Call `init()`.** Pass a language code first ('en-US' and 'zh-CN' are examples), the asset source second, and any optional settings third. Uncommenting `webrtc: true` turns on WebRTC mode for HD.

```javascript
await client.init('en-US', 'Global', { 
  patchJsMedia: true,
  // webrtc: true  // Optional: Enable WebRTC mode for HD
});
```

**3. Gather the four join arguments.** The `signature` is the Video SDK JWT (JSON Web Token), which comes from the server. The `topic` is the session name, and it has to match the `tpc` value inside that JWT. The `userName` is the name displayed for the user, and `password` is an optional session password.

**4. Join.**

```javascript
await client.join(topic, signature, userName, password);
```

Three rules govern what happens at this point. The session begins when the first user joins it. The host is whichever user has `role=1` in the JWT. Although the password argument is optional, it becomes required for all users once the host has set one.